A backend engineer at a recipe website has added reusable templates, such as "plan a week of dinners", to her Model Context Protocol (MCP) server. So far she has announced them only in a README, and she needs a way for connecting clients to learn from the server itself that templates are offered.

These templates are MCP prompts. In specification version 2026-07-28, a server that supports prompts MUST declare the `prompts` capability in its `DiscoverResult`:

```json
{
  "capabilities": {
    "prompts": {
      "listChanged": true
    }
  }
}
```

The `listChanged` flag tells clients whether the server will emit notifications when the list of available prompts changes. Editors at her company add seasonal templates often and she intends to notify clients of each change, so she sets it to `true`.